**Sending a function's output back to Claude**

Once the developer's Python function has run, three messages go to the Claude API in the Claude Cookbook customer service agent recipe of April 3, 2024. First comes the user's original message, and second comes Claude's own response as `{"role": "assistant", "content": response.content}`. The third has the role `user` and this content:

```python
[{"type": "tool_result", "tool_use_id": tool_use.id, "content": str(tool_result)}]
```

The output is sent as a string and is tied to Claude's request by the ID of that request's `tool_use` block. The block type for this reply is `tool_result`.